**I turned on Code Mode in my `settings.json` but nothing changed. My Claude Desktop on 3P laptop is configured by MDM. What's blocking it?**

Your organization's configuration may be. Code Mode is the experimental Claude Code feature where Claude writes scripts that call its tools. On a device configured from a bootstrap server or a managed source such as an MDM profile, it stays off while any of these holds:

* `allowedEgressHosts` doesn't contain `*`, unless the administrator allows Code Mode where the sandbox is required
* `allowedWorkspaceFolders` is set
* `disabledBuiltinTools` removes a tool from Code sessions
* `builtinToolPolicy` sets a tool or a rule to `"ask"`

One exception: a session already in Code Mode on an SSH host can remain in it until the user archives or deletes the session.